**How `tags` filter values combine**

The `tags` filter on the Claude API's beta Get Cost By Dimension endpoint follows fixed matching rules. Several values under one key are joined with OR. Separate keys are joined with AND. An empty value selects usage that has no value for that key. Across all keys, one request holds at most 20 values. The filter gets a 400 with a parent organization's API key or where the organization can't use these tags, and its contents can appear in request logs. Organizations with HIPAA readiness enabled have no access to the endpoint.

```http
GET /v1/organizations/analytics/cost?starting_at=2026-09-01T00:00:00Z&tags[claude_project][cost_code][]=CC4410&tags[claude_project][<key>][]=<value>
anthropic-beta: analytics-usage-cost-2026-08-24
```